**The `tool_result` content block (Claude Messages API)**

A block with `type: "tool_result"` has a `tool_use_id` that matches `^[a-zA-Z0-9_-]+$`, plus optional `cache_control` and optional `content`. When present, `content` is either a string or an array. The array can hold six block types: `text`, `image`, `search_result`, `document`, `tool_reference` and `browser_state`.

```json
{
  "type": "tool_result",
  "tool_use_id": "example_id_1",
  "content": "18°C and clear"
}
```